Upgrading an older bucket in place is the wrong move if you want Enterprise Frontier Safeguards (beta) to deliver Transcripts and Safety Cases and its roles have fixed names like `anthropic-efs-ingest`. Keep the setup file away from that Amazon S3 bucket. Customers on Claude Platform on AWS talk to their Anthropic account team first. The solution is a different bucket, and if the Claude Console's file for it also shows fixed role names, don't run it; contact the account team. Before saving the workspace, choose the replacement for both **Sealed Safety Data storage** and **Safety Case and Transcript storage**.